The module path `github.com/anthropics/anthropic-sdk-go/v2` identifies Anthropic's Go SDK for the Claude API, and passing it to `go get` installs the library:

```bash
go get github.com/anthropics/anthropic-sdk-go/v2
```

The path has three parts to copy exactly: the `anthropics` organization on GitHub, the `anthropic-sdk-go` repository name and the `/v2` suffix. Once installed, the SDK gives a Go program access to the Claude API and to beta tool use through `BetaToolRunner`.